**Lucky break: our Claude app got cheaper after a prompt edit, just not for the reason we predicted. Ship it anyway?**

No. In an eval-driven cost-reduction search, a cost win that arrives through a mechanism other than the predicted one is a rejection. If you expected the edit to remove duplicate lookups and the tool-call count never fell, the lower bill is an unexplained confound, meaning something you have not identified produced it, and it will not survive contact with production. The mechanism gate, one of three pre-registered adoption gates along with quality band and cost margin, requires the predicted cause to appear in the measurements. A good cost number cannot substitute for it.